**A conversation about moving from Claude Sonnet 5 to Claude Sonnet 5.6**

Two developers, Ines and Kofi, were deciding when to migrate a chat service.

"Both models cost $2 per million input tokens and $10 per million output tokens," Ines said. "So price shouldn't enter into it."

Kofi pointed out that the service uses prompt caching heavily. "The base prices match, but cache reads are priced differently from model to model. A cache read costs 10% of the base input price on Claude Sonnet 5, which is $0.20 per million tokens. On Claude Sonnet 5.6 it costs 5%. The caching rates are in the full price list, the Pricing page at https://platform.claude.com/docs/en/about-claude/pricing."

Ines moved on to timing. "Claude Sonnet 5 is a legacy model. Would a legacy model still have an entry on the Model deprecations page?"

"It does, because that page covers every Claude model," Kofi answered. "You can open https://platform.claude.com/docs/en/about-claude/model-deprecations and read the lifecycle status and retirement commitment for Claude Sonnet 5 next to those of the other models. Its status is Active (legacy), and retirement comes not sooner than June 30, 2027."

"I looked for that date under 'Model IDs and versioning' yesterday," Ines admitted.

"That page has a different job. It explains how model IDs, aliases, and pinned snapshots work, so it helps when we think about the string `claude-sonnet-5` in our code. Status and retirement belong to 'Model deprecations'."

They agreed that Ines would recompute the monthly bill with each model's cache read rate, while Kofi read the migration guide on what changes when moving from Claude Sonnet 5 to Claude Sonnet 5.6.